**Q:** Need more time on a request. When does the dsar-response skill say to tell the requester?

**A:** Early. The dsar-response skill, part of the privacy-legal plugin in Anthropic's claude-for-legal repository, advises that if an extension will be needed for a Data Subject Access Request (DSAR), the "we need more time" notice should go out well before the first deadline. Its reason is that day-of extensions look bad. The skill also has Claude check whether the applicable regime offers an extension mechanism at all, how much extra time it buys, and what notice the data subject must receive to invoke it.